# Session and thread usage in Claude Managed Agents

Claude Managed Agents (beta, header `managed-agents-2026-04-01`) records consumption at two levels. The session object has a cumulative `usage` field, and every thread inside the session has a `usage` field of its own. Both levels report `list_cost`, which is consumption priced at public list rates, and `active_seconds`, which is running time. The session's `list_cost` is a whole number of cents in a string, so this excerpt from a session object shows $1.87:

```json
{
  "status": "idle",
  "usage": {
    "list_cost": { "amount": "187", "currency": "USD" },
    "active_seconds": 342.5
  }
}
```

The Java and PHP SDKs spell the two fields `listCost` and `activeSeconds`. The C# and Go SDKs use `Usage`, `ListCost` and `ActiveSeconds`.

Adding up the thread costs does not reproduce the session cost exactly. Each thread's figure is rounded independently, and thread figures leave out the session's running-time cost. When the two disagree, the session's `list_cost` is authoritative.

Fetching the session is one way to read the totals, but polling is unnecessary. A `session.usage` event delivers the same cumulative snapshot, both on the session stream and in the event history. It contains the `usage` object and, for a session that has a budget, the `budget` too.

No timer drives this event. It follows idle transitions: the session emits one immediately before going idle, for any stop reason, and one when a thread pauses at a session budget.

For inspection without code, the session viewer in the Claude Console lists every thread with its cost in the Inspector's **Threads** tab. The viewer is always on for Managed Agents and is in beta on every model, on both the Claude API and Claude Platform on AWS.